**Q: Didn't Notion only see real time savings from Claude Managed Agents once the finished product shipped?**

A: No. Notion product manager Eric Liu said the gains showed up even with the early prototype, when Notion saw 12 hours of prototyping work collapse into about 20 minutes. He also described his own experience prototyping new Notion features with the task board, where moving a task to start invokes a Claude session. Liu had about 30 tasks and dragged all of them to start. He went to get a snack, and when he came back all the prototypes were made. He then tagged in a teammate, and the two worked on the same output together in Notion.